**Annotated listing: separating summary from answer in the Python SDK**

The program below asks Claude Opus 5.6 a planning question through the Messages API and prints the reasoning and the answer under separate labels.

```python
client = anthropic.Anthropic()

response = client.messages.create(
    model="claude-opus-5-6",
    max_tokens=16000,
    thinking={"type": "adaptive", "display": "summarized"},  # (A)
    messages=[{
        "role": "user",
        "content": "A 6-hour job starts at 21:30. Does it end before a 03:00 backup?",
    }],
)

for block in response.content:                    # (B)
    match block.type:
        case "thinking":
            print(f"Thinking: {block.thinking}\n")  # (C)
        case "text":
            print(f"Answer: {block.text}")          # (D)
```

**(A)** A thinking block is the part of the response that holds Claude's work before the answer, and by default its text is empty. The `display` value `"summarized"` fills it with a readable summary, which is useful for showing users the reasoning or for finding out why a prompt misfires. The bill stays the same: thinking tokens are charged as output whether they are shown or not.

**(B)** The loop visits every block and branches on `block.type`, because the first block isn't always the answer.

**(C)** `block.thinking` holds the summary. It is never the raw thinking.

**(D)** `block.text` is the answer itself.

**If you stream instead.** Summaries can also be delivered in a stream. Timing matters on this model: Claude Opus 5.6 and Claude Sonnet 5.6 deliver the summary once the reasoning has finished, so it cannot serve as a live view of thinking in progress on those two models.